A university's IT group runs a bulk job that brings Claude into a Slack channel for every course. Partway through, responses turn into `429`, and the job's home-made fix is a fixed pause chosen by guesswork.

The Claude Tag API, in beta and restricted to Claude Enterprise organizations, tells the caller how long to wait. A `429` response's `retry-after` header holds a number of seconds. The job should read it, pause for that long, and then send the request again.

Two things can produce the status. The organization may have exceeded one of the Claude Tag API rate limits. Alternatively, on a setup request, Slack may have limited the channel lookup. A bulk channel setup job could meet either one, and waiting for `retry-after` seconds before resending handles both.